Late on a Friday, Mei signs off on an AI-written fix by commenting with its commit hash. The agent then pushes one more commit, and her sign-off is marked out of date. Meanwhile her teammate clicks Approve, and the status doesn't move.

Both effects come from how Agent Approval Check, the GitHub Action in anthropics/claude-code-action, re-evaluates. It runs again on every new push or comment. A push moves the head SHA, the hash of the pull request's latest commit, so earlier `/approve <old-sha>` comments are flagged stale. Mei needs to comment `/approve` again with the new head SHA. Her teammate's native approving review still counts toward the threshold, but it does not trigger a run on its own. It is picked up the next time the workflow runs, on a push or an `/approve` comment, so Mei's fresh comment will also bring that review into the count.